**The MCP server's role with workload authorization grants**

The MCP server handles access tokens, while the authorization server handles grants. A workload authorization grant is a short-lived JWT identifying a Claude Managed Agents agent; Anthropic sends it to the authorization server's token endpoint, which verifies it and returns a bearer access token. At the MCP server, that access token is validated the same way as any other access token. Workload authorization grants are currently in beta and available by request.